**Getting a plugin to load in Cowork tasks**

To have a plugin load in your Cowork tasks, save it to your Claude account by adding it in claude.ai or the Claude desktop app. Installing it from the Claude Code command line does not put it on your account. If a plugin you installed that way is missing from your account, the command-line install is the explanation.